The Claude app for iOS and Android works as a client for Claude Code sessions, so you can start, monitor, and steer Claude Code tasks from a phone. It reaches two kinds of work in the cloud, cloud sessions and projects. It also reaches a session running on your own machine through Remote Control, the feature that links the app to a local session. On an iPad, you install the same iOS app.